A reminder that says "please call us at [phone number]" is of little use to the patient who receives it. In a recorded Claude Academy example, a dentist's booking app on Claude Platform would have texted exactly that, signed "[Practice Name]", because its prompt listed only the patient, date, time, and treatment. Claude marked the spots where it had no facts, and an app that forwards replies unchecked has no one to complete them. These unfilled bracketed spots are called blanks.